# Worked example: from an unfamiliar PDF to a spreadsheet

Suppose that `document.pdf` contains tables needed in Excel. The recipes in Anthropic's `pdf` skill, from the anthropics/skills repository, can be applied in three steps.

**Step 1: inspect the file with pypdf.** `PdfReader` opens the document and `len(reader.pages)` reports the number of pages. The object `reader.metadata` carries `title`, `author`, `subject` and `creator`. Plain text is collected by calling `extract_text()` on every page, as the skill's quick start does.

```python
from pypdf import PdfReader, PdfWriter

reader = PdfReader("document.pdf")
print(f"Pages: {len(reader.pages)}")
meta = reader.metadata
print(f"Title: {meta.title}")
print(f"Author: {meta.author}")

text = ""
for page in reader.pages:
    text += page.extract_text()
```

**Step 2: look at the tables with pdfplumber.** This library opens the file in a `with` block. On each page of `pdf.pages`, `extract_text()` gives text with layout and `extract_tables()` returns the tables, which can be printed one row at a time.

```python
import pdfplumber

with pdfplumber.open("document.pdf") as pdf:
    for page in pdf.pages:
        for table in page.extract_tables():
            for row in table:
                print(row)
```

**Step 3: export with pandas.** Empty tables are skipped. For the others, `table[0]` supplies the column headers and `table[1:]` the data. The joining and saving happen only if at least one table was found.

```python
import pandas as pd

with pdfplumber.open("document.pdf") as pdf:
    all_tables = []
    for page in pdf.pages:
        tables = page.extract_tables()
        for table in tables:
            if table:
                df = pd.DataFrame(table[1:], columns=table[0])
                all_tables.append(df)

if all_tables:
    combined_df = pd.concat(all_tables, ignore_index=True)
    combined_df.to_excel("extracted_tables.xlsx", index=False)
```